**Limiting a new Managed Agents session to ten cents**

To stop a Claude Managed Agents session (beta) from spending much beyond ten cents at list price, describe the limit as an object of type `limit` whose `max_list_cost` has the currency `USD` and the amount `"10"`, counted in cents. In the Python SDK, version 0.121.0 or later, that object goes into the session at creation, with `analyst` and `env` standing for an existing agent and environment:

```python
cap = {"type": "limit", "max_list_cost": {"currency": "USD", "amount": "10"}}

session = client.beta.sessions.create(
    agent=analyst.id,
    environment_id=env.id,
    budget=cap,
    initial_events=[
        {
            "type": "user.message",
            "content": [{"type": "text", "text": "Research the observability market."}],
        }
    ],
    betas=["managed-agents-2026-04-01"],
)
```

Reading `session.budget.max_list_cost` afterward confirms the value. The parameter that carries the limit is `budget`.